**`cast_to`, `body` and `options` in the Python EFS link call**

These three arguments of `client.post` in the Anthropic Python SDK shape the beta request that links an Amazon Bedrock project to an Enterprise Frontier Safeguards (EFS) user profile. `cast_to` is set to `object`, `body` holds the project's ARN (exactly as AWS returned it) and the application token, and `options` carries the beta header. The credential must be an Organization Admin's.

```python
import os
import anthropic

client = anthropic.Anthropic()

profile_id = "uprof_011CZkZCu8hGbp5mYRQgUmz9"

link = client.post(
    f"/v1/user_profiles/{profile_id}/providers/aws/bedrock_workspaces",
    cast_to=object,
    body={
        "workspace_arn": "arn:aws:bedrock:us-east-1:123456789012:project/proj_abc123def456",
        "application_token": os.environ["APPLICATION_TOKEN"],
    },
    options={
        "headers": {"anthropic-beta": "user-profiles-bedrock-workspaces-2026-10-21"},
    },
)

print(link)
```

On success, the response has an ID starting with `bewo_`.